**Refactoring note: building repository mounts from a list (Claude Managed Agents, Go SDK)**

Our code-migration tool used to assume one GitHub repository per session. A change to a shared API needed the frontend and the backend edited together, and a single Managed Agents session (beta) can mount both, so the hard-coded mount became a loop.

```go
repos := []struct{ URL, Path, Token string }{
    {"https://github.com/org/frontend", "/workspace/frontend", "ghp_your_github_token"},
    {"https://github.com/org/backend", "/workspace/backend", "ghp_your_github_token"},
}

resources := []anthropic.BetaSessionNewParamsResourceUnion{}
for _, r := range repos {
    resources = append(resources, anthropic.BetaSessionNewParamsResourceUnion{
        OfGitHubRepository: &anthropic.BetaManagedAgentsGitHubRepositoryResourceParams{
            URL:                r.URL,
            MountPath:          anthropic.String(r.Path),
            AuthorizationToken: r.Token,
        },
    })
}
```

The finished slice is passed as `Resources` to `client.Beta.Sessions.New`.

**One element per repository.** Each union value has a single `OfGitHubRepository` entry, so two codebases mean two elements.

**A path for each mount.** `MountPath` picks the location at which the repository appears in the session. Of the three fields it is the one that needs `anthropic.String`, whereas `r.URL` and `r.Token` are assigned directly.

**A token column per row.** `AuthorizationToken` is a field of each element. Both rows above happen to use the same placeholder, but the value is still set once per repository.

**Later token changes.** Editing `repos` affects sessions created afterwards. For a repository that is already mounted, the tool updates the existing resource, where `repoResourceID` is an ID returned by `client.Beta.Sessions.Resources.List`:

```go
_, err = client.Beta.Sessions.Resources.Update(ctx, repoResourceID, anthropic.BetaSessionResourceUpdateParams{
    SessionID:          session.ID,
    AuthorizationToken: "ghp_your_new_github_token",
})
```

Here too the token is a plain string.